A systems manager at an insurance company is responsible for old COBOL programs and a set of SAS jobs. Every estimate for moving them to something newer runs to several years, and she wonders whether the schedule can shrink.

Anthropic's guide on scaling agentic coding addresses this under the use case of modernizing legacy codebases. According to the guide, agentic coding tools help teams across industries more easily migrate COBOL, SAS, and other outdated systems to modern backends, "turning multi-year projects into months-long initiatives."

Agentic coding tools, as the guide defines them, are AI systems that act as autonomous coding agents: they understand context, plan approaches, and execute entire coding tasks with minimal human oversight. Both of the manager's technologies are named in the claim. When she cites the change from years to months, she should attribute it to Anthropic's guide.